**What are the steps to give a session stored credentials?**

*First time with Claude Managed Agents. What do I call, and in what order?*

You use a vault, the store for credentials that Anthropic manages on your behalf. The calls sit under the SDK's `client.beta` namespace:

1. Create a vault with `client.beta.vaults.create(...)`.
2. Add credentials to it with `client.beta.vaults.credentials.create(...)`.
3. Reference the vault when you create the session, via `vault_ids: ["vlt_..."]`.

Anthropic handles the fourth step: it auto-refreshes OAuth tokens before they expire and substitutes secrets at runtime. Auto-refresh depends on the `mcp_oauth` credential including a `refresh` block. The credentials themselves are never placed in the session's sandbox.